**Q: `auto_install` vs `required` for Claude Desktop on 3P plugins: what's the difference?**

The difference is whether users can opt out. Both are values of `installationPreference` in a plugin marketplace entry. With `"auto_install"`, every plugin installs automatically, including ones that you add later, but a plugin that a user uninstalls stays uninstalled. With `"required"`, every plugin installs and users can't uninstall or disable it.

Both values leave out any plugin whose archive has no `sha256`. Some marketplaces, such as a `url` marketplace on a public host, behave as `"available"` (users install what they want) unless pinned with a full commit SHA in `ref` or with `manifestSha256`. The plugins' hooks and programs reach devices without a question to the user, so set a pin to approve each version first.